Read standard input for the work item, which is JSON, and read the process environment for the session details: those are the two places where a custom work handler finds its input in self-hosted Claude Managed Agents (beta). The handler is the script that you name with `--on-work` on the `ant` CLI command `ant beta:worker poll`. Do not expect the poller to fill in the secret that the work item holds for its session. You set that one yourself, as `ANTHROPIC_WORK_SECRET`.